PR Steward, Claude Code's agent for GitHub pull requests you open, has defaults for the base branch and for generated content. When there is a conflict, it merges the base branch into your branch. It can also merge the base branch when your branch is behind. For lockfiles and generated files, it regenerates them. These defaults hold when you give no instructions and describe what PR Steward aims to do.